**Briefing: the Intuit Credit Karma plugin for Claude**

Intuit Credit Karma is one of the plugins listed in the Claude marketplace, where its page is found at claude.com/marketplace/plugins/intuit-credit-karma. The page carries an "Add to Claude" link for adding the plugin, and it sums up the offering in a short tagline: "Credit score factors & insights". The listing's own description opens with the purpose of the product: "Credit Karma helps you understand your credit health."

**The breakdown.** According to the listing, the plugin gives a user a breakdown of the key factors affecting that user's credit score. Six factors are named as being included:

1. Payment history
2. Credit utilization
3. Credit age
4. Credit mix
5. New credit inquiries
6. Total accounts

**The ratings.** The listing makes a second claim alongside the breakdown. Users can see how they are rated on each factor, so payment history carries its own rating, credit utilization carries another, and the same holds for the remaining factors. The listing states the aim of these ratings as helping users take action toward improving their credit.

These descriptions of what Intuit Credit Karma does are the claims of its marketplace listing.